**Q: Since the system prompt is frozen, is a new session the only way to tell my support agent to start answering more briefly?**

Not necessarily. It's true that in Claude Managed Agents (beta) the agent's configured `system` field is fixed for the session's lifetime, and a session update can't rewrite it. There is a separate route, though: send the session a `system.message` event, which appends system-level guidance mid-session.

This works only on models that support the event, and it adds guidance while the configured `system` text stays as it is. If you need a different `system` value altogether, create a session with agent configuration overrides, which are applied at creation.